**I thought `--tools` was an allowlist for everything in Claude Code, but my MCP tools are still there after I set it. What am I missing?**

The `--tools` flag covers only Claude's built-in tools, in a session that runs on the machine where you start it. It takes `""` to disable them all, `"default"` for the default set, or a list of names:

```bash
claude --tools "Bash,Edit,Read"
```

MCP tools aren't affected by it. To deny those, add a separate flag:

```bash
claude --tools "Bash,Edit,Read" --disallowedTools "mcp__*"
```

One more tool may outlast your list: `EndConversation` stays available while any other tool remains.